**Claude is halfway through a task in a Slack thread. If I change a host rule in the Claude Tag Bundle now, the running thread keeps the old rules until someone starts a new one, correct?**

No, the running thread gets the change too. Changes to domain entries, the rules in a Claude Tag Bundle that allow or block Claude's network requests to hosts, reach existing Slack threads as well as new ones within about a minute. An edit made through the Claude Tag API (beta, Claude Enterprise organizations only) therefore affects work in progress. If you narrow an allow entry's methods or add a block entry, Claude's next requests in that open thread can be refused. Also allow for that short delay when testing a change.